If your workload requests JWTs from its identity provider itself and exchanges them for Claude API access tokens through Workload Identity Federation, get a new JWT per exchange instead of caching one. Pay particular attention to retry logic, the typical source of reuse. By default a token with a `jti` claim can be exchanged only once, and a repeat attempt fails with the reason `jti_reused`.